**Catching the details buried in a long thread**

Rosa agreed to cook for a neighbor's gathering. Somewhere in the long text conversation were remarks about who eats what, and she can't remember whether it was a sit-down dinner or something casual outdoors.

Claude for Desktop on a Mac, with the "Read and Send iMessages" extension installed, can read the thread for her. Claude analyzes the conversation for key details, such as guests' dietary needs or the type of event, and uses them to shape both its research and the note it saves.

If the thread mentions a couple of vegetarians, one gluten-free guest and a casual backyard afternoon, Claude can look for dishes that suit those points. With "Read and Write Apple Notes" also installed, the saved note can reflect them too, for example by adding a small gluten-free version of the recipe. Rosa only needs to ask Claude to read the messages for full context.